The team running a code-review bot wants one Amazon S3 bucket to hold a workspace's safety data along with its transcripts and the cases the team reviews, all configured from a script.

Customer-owned storage in Enterprise Frontier Safeguards (EFS, in beta) covers this with two Admin API fields. `safeguards_storage` directs Sealed Safety Data. `inference_data_privacy.transcripts_storage`, the Claude Console's **Safety Case and Transcript storage**, directs Transcripts and Safety Cases. Set it to type `external` with the same ID as `safeguards_storage`. One Python SDK request can carry both:

```python
client = anthropic.Anthropic()

bucket = {
    "type": "external",
    "external_storage_id": "estrg_01SDCCSbTxrXDpWc1phhtcfK",
}

workspace = client.beta.organization.workspaces.update(
    "wrkspc_01JwQvzr7rXLA5AGx3HKfFUJ",
    inference_data_privacy={
        "safeguards_storage": bucket,
        "transcripts_storage": bucket,
        "human_review": {"type": "disabled"},
    },
    betas=["efs-2026-10-01"],
)
```

If a check fails on either storage field, Anthropic stops the whole request.